**What Salesforce returns when a record is written or removed**

About 15 days is how long a deleted Salesforce record remains in the recycle bin, because `DELETE /sobjects/{type}/{id}` is a soft delete; it answers with `204`. An update through `PATCH` on the same path answers `204 No Content`. Creation does return a body, `{id, success, errors}`, after a field map is sent to `POST /sobjects/{type}`. Reading uses `GET /sobjects/{type}/{id}`, which returns all fields unless a comma-separated `fields` parameter is given. The Salesforce plugin in Anthropic's claude-tag-plugins repository documents these four calls under the heading sObject CRUD.